A desktop technician at an engineering company pushes a new setting to the staff laptops to record tool arguments in Claude's activity logs. The push succeeds, yet the logs look the same as before.

The setting is the `otlpContentCapture` key, which a device management tool deploys to choose the content in Cowork's OpenTelemetry events (monitoring is available on Team and Enterprise plans). For tool arguments, the key lists the `toolDetails` category.

A change to the key takes effect when Claude Desktop restarts, so the technician should have users restart the app. A change doesn't reach a Cowork session that already runs in the cloud. The version matters too: Claude Desktop follows the key from 1.15962.0 for sessions on the computer and from 1.22209.3 for sessions in the cloud, and earlier versions ignore it.